A value like `9618` out of `10000`, paired with a timestamp like `2025-01-12T23:11:59Z`, tells a Claude API client where its Priority Tier input capacity stands. Those three values arrive in the response headers `anthropic-priority-input-tokens-remaining`, `anthropic-priority-input-tokens-limit` and `anthropic-priority-input-tokens-reset`. Output capacity has matching headers: `anthropic-priority-output-tokens-remaining`, `anthropic-priority-output-tokens-limit` and `anthropic-priority-output-tokens-reset`. All six accompany requests made with `service_tier="auto"` to a model covered by a commitment. Priority Tier is the legacy prioritized service tier, and commitments for it are no longer sold.